Monday mornings are crowded for the commercial director of a small medical-supply wholesaler. She needs to know which deals are moving, what the open support issues say, and what to tell her team, and she wants answers drawn from the company's actual Salesforce records.

The Claude marketplace listing for the Salesforce MCP Server, the connector that links Claude with Salesforce, describes this kind of work. It says that knowledge workers ask about pipeline, summarize cases, create campaigns, draft updates, and reason across accounts, opportunities and more. The listing states that this work is "grounded in real Salesforce data." Following that description, the director could add the connector to Claude from the listing, then ask about pipeline, request a summary of cases, and have a team update drafted without leaving the chat.